**Design note: one truncation-retry policy for Java and PHP services**

Two services call Claude Opus 5.6 through the beta tool runner, the SDK helper that runs tools and manages conversation history. One is written in Java and one in PHP. Both need the same handling for a response that stops at the output token limit.

**Policy.** On a `max_tokens` stop, discard the partial response and resend with twice the limit, capped at a ceiling we pick: 8192. Once the ceiling is reached, leave the loop. All other turns pass through untouched, so the runner appends tool-call turns and exits when none remain. Mutating on only this branch keeps the loop converging.

**Java.** The runner takes its request through `initialMessageParams` and is iterable. `getWeather` is an existing tool.

```java
BetaToolRunner runner = client.beta().messages()
    .toolRunner(ToolRunnerCreateParams.builder()
        .initialMessageParams(MessageCreateParams.builder()
            .model(Model.CLAUDE_OPUS_5_6)
            .maxTokens(1024)
            .addUserMessage("Give me a detailed weather report for every major US city.")
            .addTool(getWeather)
            .build())
        .maxIterations(10L)
        .build());

for (BetaMessage message : runner) {
    if (BetaStopReason.MAX_TOKENS.equals(message.stopReason().orElse(null))) {
        long current = runner.params().maxTokens();
        if (current >= 8192) break;
        long doubled = Math.min(current * 2, 8192);
        runner.setNextParams(runner.params().toBuilder().maxTokens(doubled).build());
    }
}
```

The conversation prefix is sent again as it was, now with more output budget.

**PHP.** With `$runner` returned by `$client->beta->messages->toolRunner(...)`, the same logic reads:

```php
foreach ($runner as $message) {
    if ($message->stopReason === BetaStopReason::MAX_TOKENS->value) {
        $current = $runner->getParams()['maxTokens'];
        if ($current >= 8192) {
            break;
        }
        $doubled = min($current * 2, 8192);
        $runner->setMessagesParams(['maxTokens' => $doubled]);
    }
}
```

The setter call drops the cut-off message. Both reading and writing use the camelCase key `maxTokens`, which mirrors the named parameter of `toolRunner()`.